**Double-clicking with the left button through the Claude API**

Two targets are possible when the Claude API's beta computer toolset performs a left-button double-click: an (x, y) pixel position given in `coordinate`, or, when that field is left out, wherever the cursor currently is. The input object describing this is `BetaComputerDoubleClickInput`. It travels inside a tool use block of type `BetaComputerDoubleClickToolUseBlock`, which belongs to the `"computer"` toolset and names the action `double_click`.

```
name: "double_click"
input: BetaComputerDoubleClickInput
```